Docker Compose installs of a Claude Enterprise MCP tunnel stack are stopped from the install's deployment directory with one line, which stops the tunnel client and removes the containers:

```bash
docker compose stop tunnel-client && docker compose down
```

Also take any daily renewal of this install off the host's schedule. If `docker compose ls -a` shows other projects from the same directory, repeat the command for each one, adding `-p <name>` after both uses of `docker compose`.